At a retail group on Claude Platform on AWS, Mateus is about to change which workspaces send traces to the shared collector. Workspaces from another account and another Region are on the same list, and his plan output looks harmless.

The plan may not tell the whole story. For an `anthropic_telemetry_destination` in the Anthropic Terraform provider, Terraform on Claude Platform on AWS sees only the workspaces of the user's own account and Region in the destination's list. The other entries are invisible to it.

Two kinds of apply can remove those unseen workspaces from the list: one that replaces the destination, and one that switches the `workspaces` argument between `all`, `include` and `exclude`. The plan does not show that removal. Since Mateus is switching from `include` to `exclude`, a clean plan is no evidence that the other account's and Region's entries will survive.